Removing the organization-wide installation from a Slack Enterprise Grid leaves transcripts in place, whereas disconnecting the Grid or a workspace deletes them. They are also deleted when the Slack app is uninstalled from a workspace, when the channel is deleted in Slack, or when the channel is removed from Claude Tag, except for what a channel removal leaves. A Claude Enterprise organization should run its Compliance API export ahead of removing a channel or disconnecting a workspace. No default retention period applies to these Claude Tag session transcripts.